**Ready-made instructions that come from a server**

A client application connected to a Model Context Protocol (MCP) server does not have to compose every instruction itself. The server can hold instruction templates that were written ahead of time and with care, and the client can use one of them in place of starting from a blank page. In MCP, these server-defined templates are called prompts.